Hana is building a note-taking tool for a sales team. It needs to hear what people say on Zoom calls, see the video, read the transcript and pick up messages typed in chat. She has to work out which permissions to request.

The answer is a set of OAuth scopes for Zoom RTMS. The partner-built Zoom plugin in anthropics/knowledge-work-plugins lists four required scopes for meetings in its RTMS webhooks reference:

| Scope | Purpose |
|---|---|
| `meeting:read:meeting_audio` | Access meeting audio |
| `meeting:read:meeting_video` | Access meeting video |
| `meeting:read:meeting_transcript` | Access transcripts |
| `meeting:read:meeting_chat` | Access chat messages |

To add them, she opens her app in Zoom Marketplace, goes to Features → Scopes → Add Scopes, and searches "rtms". Each scope matches one kind of meeting content her tool wants to read.